Retry code that expects a fallback credit token after a Claude API refusal may instead receive a token meant for resuming on a different model. In the same response, the interrupted block is absent from `content`. Both effects come from one feature being enabled: Resumable Messages. With it on, the resume token, which a refusal can return, replaces the fallback credit token.